**Q: Once our estimator confirms the design at Gate 3 in Claude for Manufacturing, the hours and price are approved too, aren't they?**

No. The plugin's `approval-gates.md` names four things that a yes at Gate 3 of Chain 1 does not cover. The hours are derived after the yes and shown at Gate 4 with their basis. The price also belongs to Gate 4. A later drawing revision is treated as a different part until someone has looked, so it re-runs the design step and comes back to Gate 3. Any cost-down idea that the part model produced stays internal and is never offered to the customer through this gate or any other.